**Checking an old version before a rollback**

Rolling a plugin back to an early version means relying on a classification that may date from when that version was stored. The Claude Enterprise Plugins API server normally works the classification out at storage time, under the rules that applied at that point. An older version can therefore extend further on members' machines than its label suggests, and a reviewer should allow for that when reading it. The label in question is the version's `reach` field.